Every request a Claude app sends pays for the instructions it carries, including instructions that were added to save money. A line that makes Claude behave more cheaply therefore has two entries in the ledger: the spending it removes through changed behavior, and the spending it adds through its own tokens, valued at the cache-adjusted price actually charged. An instruction that travels with each request in this way is a standing directive, and it has to come out ahead of its own token mass.